**`MessageBatchProcessingStatus::Ended` (Claude API Rust SDK)**

`MessageBatchProcessingStatus::Ended` is the value of `batch.processing_status` that marks a Claude message batch as having ended. Rust code waits on the Message Batches API by looping while the status is anything else. Each pass of this loop sleeps for 60 seconds, then replaces `batch` with a fresh copy from `retrieve`.

```rust
let batches = client.messages().batches();
while batch.processing_status != MessageBatchProcessingStatus::Ended {
    tokio::time::sleep(std::time::Duration::from_secs(60)).await;
    batch = batches.retrieve(&batch.id).await?;
}
```